**Stopping the approval check in one place or everywhere**

A team may want to drop the who-still-has-to-approve check from a single repository, from a GitHub organization, or from everything under its Claude organization. All three reaches are available for Claude Approvals, the pull request check on GitHub. Pick the scope first, since each one has its own switch. Whichever you pick, remove the check from GitHub's required checks beforehand, and leave the Claude GitHub App installed until Approvals is off.